# Test plan: a parser for Claude responses that may contain thinking

**Code under test.** This helper uses the Anthropic Python SDK and sorts a Messages API response into thinking summaries and answer text.

```python
import anthropic

client = anthropic.Anthropic()

def ask(prompt):
    response = client.messages.create(
        model="claude-opus-5-6",
        max_tokens=16000,
        thinking={"type": "adaptive", "display": "summarized"},
        messages=[{"role": "user", "content": prompt}],
    )
    summaries, answers = [], []
    for block in response.content:
        match block.type:
            case "thinking":
                summaries.append(block.thinking)
            case "text":
                answers.append(block.text)
    return summaries, answers, response.content
```

**Case 1: thinking ahead of text.** Feed the loop a `thinking` block followed by a `text` block. Each should land in its own list, because the helper selects by `type` and ignores position.

**Case 2: no thinking block.** Under adaptive thinking, Claude Opus 5.6 chooses whether and how much to think, and it can skip thinking when a request doesn't need it. Expect an empty `summaries` list and no exception.

**Case 3: a block with an empty field.** When `display` is `"omitted"`, the block's `thinking` field is empty. Confirm that the returned `response.content` still includes the block, since it has to be passed back to the API even when empty.

**Case 4: `display` is sent.** Assert that the outgoing request contains `"display": "summarized"`. Claude 4.7 and later models, including Claude Opus 5.6, default to `"omitted"`, and so does Claude Mythos Preview. Only Claude 4.6 and earlier models summarize by default.

**Case 5: the legacy type.** If the helper later targets a model that takes manual extended thinking (`type: "enabled"` with `budget_tokens`), rerun cases 1, 3 and 4, because `display` works with that type too.